You have created a Claude Managed Agents session with an internal wiki server attached through an MCP tunnel (Claude Platform, research preview), and you want evidence that the agent can get to it. The evidence is a tool call in the session with its result right after. To produce it, send the agent a request to use any one of that MCP server's tools. This is the connection test, the final step of the setup in the Claude Console.